The build breaks on the first try. A developer at a recycling depot is wiring Claude to an existing MCP server that exposes weighing-station tools, and Go complains about a missing package and two imports that share a name.

Using an MCP server's tools with the Anthropic Go SDK's beta tool runner involves two packages, both called `mcp`. Fetch the Anthropic one before anything else:

```
go get github.com/anthropics/anthropic-sdk-go/v2/mcp
```

Then import both, giving the Model Context Protocol SDK an alias such as `mcpsdk`:

```go
import (
    "github.com/anthropics/anthropic-sdk-go/v2/mcp"
    mcpsdk "github.com/modelcontextprotocol/go-sdk/mcp"
)
```

Their jobs differ. `mcpsdk` supplies the client side, including `mcpsdk.NewClient` and `mcpsdk.CommandTransport`, for opening a session with the server. The Anthropic `mcp` package supplies `mcp.NewBetaTool`, which turns each of that server's tools into a tool the runner can use.